Searching a genealogy app's Python code before a move from Claude Opus 4.5 to Claude Opus 5.6, a developer finds `output_format` in two places. The family tree extractor passes it a Pydantic class, and the census reader passes it a plain dictionary. Do both need rewriting?

Only one does. `output_format` is the deprecated parameter for structured outputs, which shape Claude's response to a JSON schema, and the Python SDK treats the two kinds of value differently.

- **Pydantic model passed to `parse()` or `stream()`:** It works with no change and no beta header, because the SDK sends it as `output_config`. The family tree extractor can stay as it is.
- **Schema dictionary:** In Python SDK v1.0 and later, the SDK raises a `TypeError`. The census reader should move its value to `output_config.format`.